**Q: Our workspace used to have a cap on API spend and now it doesn't. I assumed only creating and editing limits got logged. Is deletion invisible?**

Deletion has its own activity. In the Compliance API feed at `GET /v1/compliance/activities`, `workspace_spend_limit_deleted` records that a workspace-level API spend limit was deleted.

The record may include `workspace_id`, two identifiers for the limit (`spend_limit_id` and `tagged_spend_limit_id`), and `request_source`, whose values are `"admin_api"`, `"console"` and `"unspecified"`. All four fields are optional and can be null. The `workspace_spend_limit_created` activity also has an optional `tagged_spend_limit_id`, though it has no `spend_limit_id` field. The deletion activity lists no `limit_usd` field, so it doesn't report the amount of the removed limit.